Suppose a user has authorized Slack and your PHP backend holds an access token that expires at `2026-04-15T00:00:00Z`. To store it in a vault, the MCP credential store of Claude Managed Agents (beta), describe it in an `auth` array. The server address `https://mcp.slack.com/mcp` goes in `mcp_server_url`, the token in `access_token`, the expiry timestamp in `expires_at`, and the refresh settings in a `refresh` block. The entry that marks the array as an OAuth credential for an MCP server is:

```php
'type' => 'mcp_oauth',
```